**Any good first prompts for VideoDB in Claude? I never know what to type.**

The VideoDB connector's Claude marketplace listing suggests three:

- "Break down this video shot by shot: framing, on-screen text, and pacing."
- "Find where they discuss pricing in this video and combine those moments into one clip."
- "Transcribe this video and add in captions."

Each one exercises a different capability. The first asks for visual analysis, the second searches by what is said and compiles the matches, and the third covers transcription and subtitles. All three refer to "this video," which can be a public video link you share or a video in your VideoDB library.